**Q: I edited a skill that I'd already published to our Claude organization's library. I assumed everyone would pick up my changes automatically, but they're still on the old one. Why?**

Automatic updates at next use apply to skills you share with specific people or groups. A published skill behaves differently. On Team and Enterprise plans, once a skill is published to the library it is managed by your organization, and the way to update it is to publish again.

The new version goes through the same review as the original. Until that update is approved, everyone who uses the skill stays on the approved version.